**More room for long threads in a Kubernetes deployment**

Sessions on a self-hosted Claude Managed Agents server end when a turn reads a thread bigger than the event read limit, and by default that limit follows container memory. On Kubernetes, the server Helm chart grants 6 GiB unless told otherwise. To obtain a higher read limit, increase `server.resources.limits.memory` above that default and then apply the change. Deployments that have set `server.goMemLimit` must raise that value in the same change.